An update that tries to put a spend cap on an uncapped Claude Managed Agents session fails with a 400, so the decision to limit spend must be made before the session exists. On a session that was created with a cap, just two budget updates are valid, namely changing the cap and removing the budget. This behavior is why the session budget is described as create-only.